**Q: My user-cleanup script got a 429 from Zoom about concurrent requests, even though it sends very little traffic. What's going on?**

You have probably hit a concurrency limit rather than a rate limit. The rate limiting guide in the Zoom plugin (Anthropic's knowledge-work-plugins repository) calls these lock-key limits: Zoom enforces single-concurrency on certain resource operations. Only 1 concurrent DELETE is allowed on the same userId, and a POST to `/v2/users` blocks GET/PATCH/PUT/DELETE until it completes. The guide shows this error:

```json
{
  "code": 429,
  "message": "Too many concurrent requests. A request to disassociate this user has already been made."
}
```

Check whether your script sends overlapping DELETE calls for one userId.